**Briefing: standing rules in the cowork-plugin-customizer skill**

*What the skill is.* cowork-plugin-customizer belongs to the cowork-plugin-management plugin in Anthropic's knowledge-work-plugins GitHub repository. It fits a Claude Code plugin to one organization's tools and workflows, whether the job is the first setup of a generic template or a refinement of a plugin that was configured earlier. Three of its rules concern names, wording and older file layouts.

*Names stay fixed.* Claude is instructed never to change the name of the plugin or skill being customized. Directories and files are not to be renamed, and the plugin and skill name fields are not to be edited.

*Output stays nontechnical.* Todo list items, questions and summaries must all be written in plain language. Templates use the `~~` prefix to mark values that need replacing, but the skill forbids mentioning those prefixes, placeholders or customization points to the user. It asks for everything to be framed in terms of what the plugin can do and which tools the organization uses. The skill contrasts two todo items:

- Good: "Learn how standup prep works at Company"
- Bad: "Replace placeholders in skills/standup-prep/SKILL.md"

The first describes the plugin's purpose, while the second exposes a file path and the placeholder mechanism.

*Commands count as skills.* Some plugins include a legacy `commands/` directory. The skill states that the Cowork UI now presents these commands alongside skills under a single "Skills" concept. For that reason, a file matching `commands/*.md` is customized in the same way as a file matching `skills/*/SKILL.md`.